Marisol, a data engineer, had Claude running a table backfill script when the virtual machine underneath the session disappeared. The conversation later continued on a different machine, and she wants to know whether the backfill might be repeated.

It might. Her team uses a Claude Code self-hosted environment, in public beta on Team and Enterprise plans, which runs cloud sessions on runners deployed inside the company's network. A known limitation is that a command cut off by a lost runner can run again. When the session resumes on another runner, Claude sees the interrupted tool call together with a result saying that its outcome is unknown. That result doesn't say whether the backfill finished, stopped partway or did nothing, so Marisol should allow for the script being executed a second time.